To print Claude Haiku 4.5's thinking separately from its answer in Python, iterate over `response.content` and branch on `block.type`. A `"thinking"` block holds its content in `block.thinking`, while a `"text"` block holds it in `block.text`. The thinking is requested by passing `budget_tokens` with type `"enabled"`, which is extended thinking, a deprecated Messages API feature.

```python
client = anthropic.Anthropic()
prompt = "Should a $15 coupon apply before or after 25% off?"

response = client.messages.create(
    model="claude-haiku-4-5",
    max_tokens=16000,
    thinking={"type": "enabled", "budget_tokens": 10000},
    messages=[{"role": "user", "content": prompt}],
)

for block in response.content:
    if block.type == "thinking":
        print(block.thinking)
    elif block.type == "text":
        print(block.text)
```